**Limiting the tools, files and domains Claude Code reaches**

To decide whether Claude Code may run Bash, read or edit a file, fetch from a domain with WebFetch, or call an MCP tool, use its permissions, which cover these tools and others. Deny and ask rules are not absolute for every tool, however. As long as at least one other tool remains, a rule of either kind leaves one tool unblocked, and that tool is `EndConversation`.